**Security posture response, Claude Compliance API: how do I tell when the checks ran and which org they cover?**

Two fields of the `SecurityPostureRetrieveResponse` object answer that. `evaluated_at` is a string in date-time format, and it gives the time at which every control was evaluated. `organization_id` is also a string, and it holds the organization's UUID. The object, returned by `GET /v1/compliance/organizations/{organization_id}/security_posture`, describes an organization's security controls and their results at one moment. The single `evaluated_at` value applies to all of the entries in the `controls` array, while `organization_id` identifies whose controls they are.